Letting the Bedrock AgentCore service assume an IAM role takes a statement that grants the action `sts:AssumeRole` to the service principal `bedrock-agentcore.amazonaws.com`. The deployment notes of the Long-Horizon Coding Agent demo, `LEARNINGS.md`, require exactly this statement when the role is created by hand on a new AWS account:

```json
{
  "Effect": "Allow",
  "Principal": {"Service": "bedrock-agentcore.amazonaws.com"},
  "Action": "sts:AssumeRole"
}
```

Placed in a policy with version `2012-10-17`, it forms the trust policy of the demo's AgentCore execution role.